A CTO comparing audit entries for an API gateway sees a line count beside each item. She asks whether those numbers include the big libraries her team didn't write, and what else an entry should tell her.

For each inventory item, the Early Reachability Audit in the Claude Security plugin for Claude Code records five things: the entry point, the trace, the boundaries the item is early against (authentication, interaction or protocol state), the configuration required (or none), and the lines of code that are reachable.

The line count follows set rules. The counting unit is named once. The project's own code is what gets counted. Large third-party or standard-library closures are named separately, and code that lies outside the target is not counted. So the figure beside each gateway item reflects her project's own code, with any large library closure called out apart from it.